**Q: I was browsing Claude plugins and saw one called OnlyFonts. Is it a paid font store, or something else? And who's behind it?**

It isn't described as a paid store. OnlyFonts is a plugin listed in the Claude marketplace, at claude.com/marketplace/plugins/onlyfonts, and its listing describes what it offers as "Free, openly licensed fonts and the CSS to use them." So the listing promises two things: fonts that cost nothing and carry open licenses, and the CSS (the stylesheet code that styles web pages) needed to put those fonts to use. The maker is listed as "system operator," and the plugin is marked "Anthropic verified."